**Q: To put OAuth on my remote MCP server, do I have to write a login system and an endpoint where clients register?**

You need neither. Use an existing identity provider or authorization server product to protect a Model Context Protocol (MCP) server over HTTP. The authorization server authenticates the user and issues tokens. Your MCP server is the OAuth resource server, so it validates access tokens and doesn't issue them.

Client registration, the step in which an MCP client gets a client ID that the authorization server accepts, happens between the client and the authorization server. Your MCP server therefore needs no registration code. Before you pick a product, check how it handles token audience, metadata, Client ID Metadata Documents, token format, public clients, scopes, token lifetime and `iss` in responses.